**Q: Porting checklist for Microsoft Foundry: `fallbacks`, Signing in with Claude, `/v1/user_profiles`. Which carry over?**

None of the three is supported in Claude in Microsoft Foundry, but each has an alternative:

- **Server-side fallback**, which is the `fallbacks` parameter: use the client-side fallback pattern instead.
- **Signing in with Claude**: create your app in an organization on the first-party Claude API.
- **User profile endpoints** (`/v1/user_profiles`): create the profiles on the Claude API.

So one item moves to the client side, and the other two are set up on the Claude API rather than through Foundry. Changing the deployment's hosting option makes no difference, because these limits cover Foundry deployments hosted on Azure and those hosted on Anthropic alike.